**Checking status and failure reasons on Slurm**

When a binder design step has been submitted to Slurm and someone needs to know how it stands or why it failed, two commands provide the answer:

```bash
squeue -u $USER
sacct -j <id> --format=State,Elapsed,MaxRSS
```

Here `<id>` stands for the job's id. Binder Gauntlet, the de novo miniprotein binder plugin in Anthropic's anthropics/life-sciences repository, gives this pair for Route B, its route for running GPU steps as batch jobs from a Claude Code session.